**`mcp-publisher` commands**

`mcp-publisher`, the official CLI for the Model Context Protocol (MCP) Registry, has six commands, run as `mcp-publisher <command> [arguments]`. Its help output describes them this way:

```text
  init          Create a server.json file template
  login         Authenticate with the registry
  logout        Clear saved authentication
  publish       Publish server.json to the registry
  status        Update the status of a server version
  validate      Validate server.json without publishing
```

The `server.json` file holds the metadata that describes an MCP server to the Registry. The MCP Registry is in preview, so breaking changes or data resets may occur before general availability.